**Before we flip on the egress gateway for self-hosted Claude Managed Agents: our agents build projects with Gradle. Will adding the repository hosts to the allowlist cover it?**

Listing the hosts won't be enough for Gradle. Sandboxes locate the gateway, `cma-egress`, through `HTTPS_PROXY` and related proxy variables, and Java tools such as Gradle and Maven don't read those variables.

With the gateway on, it is the sandbox's only route to the internet. A program that ignores the proxy variables never sends its traffic to the gateway, so it reaches nothing, whatever `egress.allowed_hostnames` contains. The limit covers any program that ignores those variables, so check which tools your agents' commands depend on before you turn the gateway on.